A Container, in the vocabulary of Claude Managed Agents, is where an agent's tools execute: bash commands, file operations and code all run inside this isolated compute instance. It does not host the agent loop. That loop, meaning Claude plus its tool calls, runs on Anthropic's orchestration layer and reaches into the Container only by making tool calls. Unlike the Agent, Session and Environment, the Container has no API endpoint, and its provisioning configuration comes from an Environment template.